The dedupe command in the anthropics/claude-code repository (`.claude/commands/dedupe.md`) closes with notes that restrict tool use. Claude is to interact with GitHub through `./scripts/gh.sh`, rather than web fetch or raw `gh`. It must not use any tools beyond that script and the comment script, `./scripts/comment-on-duplicates.sh`; other MCP servers and file edits are named as examples of what to avoid. The notes are headed "be sure to tell this to your agents, too", so the agents Claude launches receive the same rules.